# Decision Guide: Becoming a Claude Partner, Finding One, or Connecting Claude to Tools

An organization planning work with Claude can be in several positions, and Anthropic's partners page offers a different route for each. Three questions separate three of these routes.

**Is the goal to build an enterprise AI practice for customers?**
The Claude Partner Network is the relevant program. Anthropic runs it for partners developing such a practice and supplies them with training, technical support, and co-investment. The way in is to apply to the network.

**Is the goal to get outside help with Claude?**
The services and reseller partner directory is the place to look. It lists Anthropic's network of services partners and resellers, and their role is to help businesses buy, deploy and build with Claude.

**Is the goal to have Claude work with existing tools and data?**
Plugins address this need. They are powered by the Model Context Protocol, abbreviated MCP, and there is a variety to choose from. Anthropic states that Claude can work with a user's tools, databases, and applications and give more relevant responses.

The first two routes face in opposite directions. A firm that wants to serve customers with an enterprise AI practice applies to the Claude Partner Network, while a business that wants assistance browses the directory of services partners and resellers. The plugin route concerns what Claude works with, namely tools, databases, and applications.